**My agent keeps ignoring a tool I gave it. I assumed descriptions were just comments for developers, so mine says "gets data". Does that matter?**

It matters a great deal, and it is the first thing to fix. In the Claude API, a tool's `description` field is what Claude reads to decide whether to call that tool. Vague descriptions are the number one reason agents misfire or fail to pick up the tools available to them.

Be specific about what the tool does. Compare "gets data" with "Get today's current weather for a city." and "Get the weather forecast for the next few days for a city." Those two descriptions let Claude match a question about today's weather and the next few days to the right tool for each part. Saying what comes back helps too, as in "Returns the full text of that code section."